To get a beginner's explanation of how DNS works from the eli5 community plugin, a user enters a slash command and then writes the subject after it:

```
/eli5 how does DNS work
```

Any other topic can take the place of the DNS question, because the plugin is meant to explain any topic to someone with no knowledge of it. The part that calls the plugin is the command `/eli5`. The eli5 plugin is found in anthropics/claude-plugins-community on GitHub, a deprecated repository whose notice asks users to reinstall plugins from claude.ai/plugins.